**Q: I'd be nervous scheduling `/optimization-review` from Windsor.ai for Social Ads. Won't it start changing my campaigns while nobody is watching?**

It won't, according to Windsor.ai's listing for the plugin in the Claude marketplace. The `/optimization-review` command is a read-only review of every connected ad account, and it ends in a numbered list of proposed changes. The listing describes it as "safe to run as a scheduled task because it never applies anything." What you get from a scheduled run is the review and the numbered proposals, with the ad accounts left as they were.